Diego manages a help desk for a bicycle retailer. While testing tools that let a language model search closed support tickets, he finds that his question copies a ticket's exact title, so one search hands over the answer.

Anthropic's MCP Server Evaluation Guide, from the mcp-builder skill, rules this out. When evaluating an MCP server, which exposes tools to an LLM, questions must not be solvable with straightforward keyword search. The guide says not to include specific keywords from the target content and to use synonyms, related concepts or paraphrases instead. A question should require multiple searches, analyzing multiple related items, extracting context and then deriving the answer. Diego removes the ticket's wording, describes the fault in different terms, and phrases the question so the LLM must compare several related tickets before it can name the right one.